Between 60% and 90% of code, varying by engineer, was AI-written at one agent platform startup by the time Anthropic profiled it, compared with roughly 30% in early 2025. The shift took weeks, not months, and more attention now goes to architecture, product judgment and quality. Stanislas Polu, co-founder and CTO, described engineers moving away from writing code and toward directing, reviewing and orchestrating what AI generates. The company is Dust.